# Pre-release checklist for a partner product on Claude Managed Agents

Run through these items before shipping a product that integrates Claude Managed Agents. The feature is in beta on the Claude API, Amazon Bedrock, Claude Platform on AWS, and Claude Models on Google Cloud (Anthropic managed).

**Capacity**

1. Estimate the busiest minute of creation traffic. Endpoints that create resources such as agents, sessions and environments allow an organization 300 requests per minute. A release announcement that brings 400 users who each start a session within one minute would exceed that limit, so spread the starts over more than a minute.
2. Look up the organization's spend limits and usage-tier rate limits. They apply on top of the Managed Agents endpoint limits of 300 create and 1,200 read requests per minute, so staying under those two figures covers only part of the picture.

**Branding**

3. Decide whether the product mentions Claude at all. Claude branding is optional for partners, and a product may ship without it.
4. If Claude is referenced anywhere in the product, compare each label with Anthropic's rules on allowed and disallowed names. The choice to mention Claude is free, but the wording is governed by those rules.
5. Review the product as a new user would see it. It should carry its own brand and should not look like Claude Code, Claude Cowork or any other Anthropic product.
6. Send unresolved branding compliance questions to the Anthropic sales team at https://www.anthropic.com/contact-sales.